# Worked Example: Building a Zoom Team Chat Bot

A developer wants an integration that posts in Zoom Team Chat under a bot's identity. She follows the Team Chat get-started guide from the Zoom plugin in Anthropic's `knowledge-work-plugins` repository. Because the messages should appear as sent by the bot, she picks the bot type, which uses the Chatbot API, `client_credentials` auth and the `/v2/im/chat/messages` endpoint family.

From her app's config she collects four values:

- `ZOOM_CLIENT_ID`
- `ZOOM_CLIENT_SECRET`
- `ZOOM_BOT_JID`, which the guide marks for the bot type
- `ZOOM_ACCOUNT_ID`, which the guide marks for bot-type use cases

Next she needs a token. She directs the token request to `https://zoom.us/oauth/token` and sets the grant type:

```
grant_type=client_credentials
```

With the token obtained, she sends messages through the Chatbot API call:

```
POST /v2/im/chat/messages
```

The bot path has one more piece, a webhook endpoint, which is a URL her application exposes to receive interactive events. She adds it and consults the files that the guide lists for this path: `examples/chatbot-setup.md`, `concepts/webhooks.md` and `references/message-cards.md`.

Her plan includes buttons and a slash command, but she does not build them yet. The guide calls for a minimal smoke test first, and for a bot-type integration that test is a single plain text bot message. A user-type integration, built on the Team Chat API, would send one plain text channel message instead. Once the test message has been sent, she moves on to the advanced features: buttons, forms and slash commands.